# Design note: attributing messages in remote session exports

**Goal.** Label each exported message with the best available information about who is behind it, using the Compliance API's remote session endpoints for Claude Enterprise organizations.

**Join two endpoints on the session `id`.** The messages endpoint returns a `session` envelope next to its `data` array and `next_page`, but three envelope fields never carry data there. This excerpt shows them, with `scheduled_task_id` beside them:

```json
{
  "user": {
    "id": "user_01WxYzAbCdEfGhJkMnPqRsTu",
    "email_address": null
  },
  "started_by_user": null,
  "claude_project_id": null,
  "scheduled_task_id": null
}
```

The exporter therefore takes `user.email_address`, `started_by_user`, and `claude_project_id` from the list at `/v1/compliance/apps/sessions/remote`. For `scheduled_task_id`, either endpoint works, because both report an identical value.

**Use `sent_by_user_id` where it is set.** On agent-owned sessions, this message field names the user who sent a particular user message, provided that a sender can be attributed. In every other case it is `null`, and that includes all assistant messages. The exporter writes the sender only when the field has a value.

**Do not equate the role with a human author.** A message whose `role` is `user` may not come from a person, so the export column is labeled "role" and a separate column holds the sender.

**State the record's limits.** The export notes that the API omits thinking blocks and images, and that a transcript does not contain every message that reached Claude.